"Would you be open to a brief conversation?" is the kind of soft ask that ends a private equity cold email in Anthropic's outreach structure. Three parts precede it: a short introduction of the sender and firm, a specific reason the company stood out (its product, market position or growth), and a statement that the firm wants a partnership and not just a transaction. This four-part layout for emails to founders and CEOs comes from the deal-sourcing skill in anthropics/financial-services.